**Q: Once we've mapped the current workflow, I assume we keep it as is and just slot the agent into the steps it can do. Right?**

Not according to Anthropic's forward deployed engineering (FDE) team. Design starts from the current-state process, but the team suggests first reimagining what the end-to-end workflow should look like with an agent in it. Some steps go away, some are added, and the flow itself may change. It also helps to plan early how the new process fits with the related workflows that depend on it. The resulting target state sets out which steps the agent takes, which stay with people, what those people do differently, where a person reviews the agent's work, and what happens to a case the agent cannot handle.